# Decision guide: ways to switch off iOS Simulator access in Claude Code Desktop

Claude Code Desktop on macOS includes an iOS Simulator pane, in public beta, and gives Claude simulator tools for controlling the simulated device. Several controls restrict them, and they differ in who sets them and what keeps working.

**You want to stop Claude using simulators in your own app.** Turn off simulator access in the desktop app's settings. That takes away Claude's simulator tools.

**You administer managed settings and want developers to keep using the pane by hand.** Use the `disableMobileSimulatorTools` managed setting. Claude's tools are blocked, people can still tap through apps in the pane, and nobody can undo the block from inside the app.

**You are an Owner on a Team or Enterprise plan and want the pane and the tools gone for everyone.** If you see the **Mobile simulators** toggle under **Organization settings > Claude Code** (https://claude.ai/admin-settings/claude-code), turn it off. Two details matter:

* It takes effect right away for members who quit and reopen Claude Desktop. For anyone who doesn't, Claude's tools turn off at the app's next check, which happens about once an hour.
* It doesn't block the shell. Claude can still run commands such as `xcodebuild` and `xcrun simctl`.

**Your organization sets the `requireCoworkFullVmSandbox` policy key.** That key removes both the pane and Claude's simulator tools. Members see "The simulator isn't available while the full VM sandbox is required." until an administrator removes the key.

| Control | Claude's tools | Pane |
|---|---|---|
| `disableMobileSimulatorTools` | Off | Usable |
| **Mobile simulators** toggle off | Off | Off |
| `requireCoworkFullVmSandbox` | Off | Off |